Code that processes Message Batch results from the Claude API has four cases to cover. A request may come back as `"succeeded"`, as `"errored"`, as `"canceled"` (spelled with one l), or as `"expired"`. Checking only for success and error would leave the last two outcomes unhandled. The value that distinguishes these cases is found on each line of the results file, in the `type` field of the `result` object, written as `result.type`.